**The `allowed_domains` parameter on a command**

`allowed_domains` is a parameter on an individual command that Claude runs under Claude Code's Bash sandboxing, and it lists hosts (websites or servers) for that command. When the sandbox network proxy refuses a request with the reason `not in this command's allowed_domains`, the fix applies in the auto permission mode: ask Claude to rerun the command with the missing host included in the command's `allowed_domains` parameter.